Small cleanups seemed harmless to the developer of a camping-gear advisor on Claude Sonnet 5.6. His storage layer fixes typos in Claude's replies, removes duplicate user messages, and re-sorts turns by timestamp. Chats that send thinking blocks back now hit 400 errors.

Each cleanup can fail the prefix check, which compares `system`, `tools`, and earlier messages with what preceded a thinking block when Claude produced it. These all count as changes:

* Rewording even one word of a tool description.
* Changing, inserting, moving, or deleting an earlier message, whatever its role.
* Changing text that comes before a thinking block in its own message.

Only thinking that already follows the change becomes invalid. Claude Sonnet 5.6 rejects the request with a 400 error when `prefix_mismatch_behavior` is unset. The storage layer should resend history untouched and put corrections in a new message at the end.